To recover room after Docker's disk fills under self-hosted Claude Managed Agents on Docker Compose, sacrifice one unneeded session's volume. List candidates with `docker system df -v` and look for names shaped like `<project>-ws-<session-id>`. Running `docker ps --filter label=cma-server.session=<session-id>` shows the container for that session, and `docker stop` both halts and removes it. Repeat the stop for whichever sessions are consuming the disk. The files can't be recovered after the final command:

```bash
docker volume rm <volume-name>
```